**Q: Example subjects for a concept-map playground?**

The concept-map template of the playground skill, in the Playground plugin of anthropics/claude-plugins-official, lists five example topics:

- A codebase architecture map covers modules, data flow and state management.
- Framework learning includes how React hooks connect and the Next.js data fetching layers.
- System design shows services, databases, queues and caches, and how they relate.
- Task decomposition goes from goals to sub-tasks, with dependency arrows and knowledge tags.
- An API surface map shows endpoints grouped by resource, shared middleware and auth layers.

Each of these would be built as a playground, which is a self-contained HTML file. In this template the file holds a canvas of draggable nodes and edges, a sidebar and a prompt to copy.